Filtering by time with square brackets is right in only one place: the Safety Cases API, where a range filter looks like `updated_at[gte]`. Elsewhere in the Claude Platform Compliance API the field and the comparison are separated by a dot. A request that carries the bracket habit over and sends `created_at[gte]` receives HTTP 400 with type `invalid_request_error`. The message supplies the correction: `Unknown query parameter: 'created_at[gte]'. Did you mean 'created_at.gte'?`